Priya manages forty Linux workstations in a university research lab. The lab has been running Claude Desktop through Amazon Bedrock and is moving to Claude Enterprise, and the researchers want their chats and projects to come along. Nothing migrates until she turns the migration on.

She copies the **Organization ID** from **Organization settings > Organization and access**, without braces, and edits the root-owned `/etc/claude-desktop/managed-settings.json`. The new keys belong at the top level of the object already in that file, beside her other keys, and the ID is a JSON string in quotation marks:

```json
{
  "importThirdPartyHistoryIntoOrgUUID": "YOUR-ORGANIZATION-UUID",
  "forceLoginOrgUUID": "YOUR-ORGANIZATION-UUID"
}
```

`importThirdPartyHistoryIntoOrgUUID` names the organization that receives the earlier work. `forceLoginOrgUUID` is optional. It makes the app block Claude accounts outside that organization, such as a personal account, where nothing would migrate.